The XLSX run sheet is the spreadsheet output of the payroll-prep skill in Anthropic's Small Business plugin. It has one row per person per pay type. It also includes a detail tab that holds every punch, meaning each time-clock entry. The purpose of that structure is auditability: the owner or their bookkeeper can audit any line on the sheet.